Producing a client-ready deck from inside Claude follows two steps in Anthropic's January 26, 2026 description: first create a presentation outline, then customize the branding and design in real time. Both steps take place in an interactive connector, which is a tool that shows up in the conversation by way of MCP Apps. The connector for this work is Canva.